**Can a developer add our public IP range to their own `~/.claude/settings.json` so that Claude Code accepts the gateway, or does IT need to do that?**

IT has to deploy it. `gatewayInternalNetworks`, the key that declares the public IPv4 blocks of your internal network so that `/login` accepts a cloud gateway there, is a managed-only setting, and it needs Claude Code v2.1.268 or later.

Even among managed channels, Claude Code reads it only from sources on the machine itself:

- `managed-settings.json`
- the macOS plist
- the Windows HKLM registry
- a policy helper

A value placed in the HKCU registry or delivered through server-managed settings is ignored.